A holding company runs Claude Enterprise with a parent organization and several linked subsidiaries. Its platform engineer, Yusuf, wants one script to show who a Plugin is for inside a subsidiary, without collecting a separate key from each one.

The Plugins API's List Plugin Installation Settings endpoint supports this through the `organization_id` query parameter. A `read:org_audit` or `read:compliance_org_data` key created for all of a parent organization's linked organizations can name a child organization to read instead of the organization the key was created in. Yusuf passes the child's UUID or its `org_`-prefixed ID:

```
GET /v1/organizations/plugins/{plugin_id}/installation_settings?organization_id={child_org_id}
```

Any other key may pass only its own organization's ID. A key with no organization of its own must always pass `organization_id`. The `read:compliance_org_data` scope works only while the Compliance API is enabled.